The payload of a Claude Managed Agents webhook (beta) identifies what happened through two values: the event `type` and the `id`. The full object is not included. On receiving, say, a `session.updated` event, the handler retrieves the session itself with a `GET` call to see its current properties. Two benefits come from this design: a retried delivery never hands over stale data, and each delivery stays small.